**Briefing: Paytm Payment Gateway for Claude**

**What it is.** Paytm Payment Gateway connects Claude to a Paytm merchant account so that Claude can reach the merchant's payment operations. It is offered as a listing on the Claude marketplace.

**Where it is listed.** The address is claude.com/marketplace/plugins/paytm-for-business. The final part of the address, `paytm-for-business`, differs from the displayed name, which is Paytm Payment Gateway. Under that name sits the line "Make Claude your Paytm Payments assistant."

**Who it is meant for.** Merchants, developers and operations teams are the groups that the listing says it was built for.

**How the listing describes Claude's role.** In the listing's words, "Claude becomes your payments co-pilot." The listing adds that Claude works directly with the user's Paytm merchant account.

**What the tools cover.** Most of the tools deal with four subjects: orders, payment links, refunds and settlements. Three further tools fall outside those groups. The first, `fetch_payment_options`, names payment options as its subject. The second, `fetch_card_bin_details`, names card BIN details. The third, `fetch_subscription_status`, is the one tool whose name refers to subscriptions.